**Advice column: does every agent on my team need the same model and tools?**

*I am building on Claude Managed Agents with the Python SDK. My lead agent runs on `claude-opus-5-6`. Do its helpers have to match it?*

They do not. In a multiagent session (beta), each agent runs in its own thread with the model, system prompt and tools from its own config.

Take a team for code changes. You call `client.beta.agents.create(...)` three times: once for a "Concurrency reviewer" on `claude-sonnet-5-6`, once for a "Test writer" on `claude-sonnet-5-6`, and once for an "Engineering lead" on `claude-opus-5-6`. The specialists have no `multiagent` argument. The lead does, and it refers to them as `reviewer.id` and `test_writer.id`.

Tools are set per agent in the same way. This lead gives up the web and keeps everything else in its toolset:

```python
tools=[{"type": "agent_toolset_20260401",
        "default_config": {"permission_policy": {"type": "auto"}},
        "configs": [{"name": n, "enabled": False} for n in ("web_fetch", "web_search")]}]
```

The test writer disables those two tools with identical `configs` and also writes `"enabled": True` into its `default_config`.

Document work can lean on a faster model for its first stage. An extractor on Claude Haiku 5.5, for instance, turns each input document into one JSON file. A verifier agent checks every file against the document behind it. The lead applies the corrections and writes the finished table to `/mnt/session/outputs/`.

One caution about that verifier: it belongs in a pipeline over many documents. An agent that answers questions one at a time, such as a support agent, should work out each answer itself without a roster of checkers, because every extra pass multiplies the cost of each answer. The exception is a user who explicitly asks for a checker.